Two services at a solar-panel installer audit the same set of Claude Managed Agents (beta) environments. One is written in Python and the other in Go, and a new hire wants to know whether the Python loop can be translated line for line.

It can't, because the Anthropic SDKs expose auto-pagination differently. In Python and TypeScript, iterating the list result directly fetches page after page:

```python
for environment in client.beta.environments.list():
    print(environment)
```

The other SDKs, Go among them, offer the auto-paginating iterator through a separate method. Iterating the plain result of Go's `client.Beta.Environments.List` covers one page only, so the Go service has to use the separate method to see every environment. Whatever the language, the iterator follows the `next_page` cursor and moves forward only.